**`extraHeaders` on the Claude API PHP client and the workspace header**

The client's `extraHeaders` is the wrong place for `anthropic-workspace-id` in the Claude API PHP SDK. The tool runner and the Managed Agents methods send their own `extraHeaders`, which replace the client's, so a workspace header placed there is lost on those requests. For an API key that isn't scoped to one workspace, the header belongs in a client middleware, a function registered under `'middleware'` in `requestOptions:`. Passing `workspaceID:` on each `create()` call is the other option.